**Q: I keep my Claude API tool descriptions to one line, figuring the name and schema say enough. What should I fix first to get better tool use?**

Rewrite the descriptions. Extremely detailed `description` text is by far the biggest factor in tool performance. Target at least 3–4 sentences per tool, and go longer for complex ones. Cover:

- what the tool does
- when to use it, and when not to
- each parameter's meaning and its effect on behavior
- caveats and limits, such as information the tool doesn't return

A good `get_stock_price` description, for example, says the ticker must belong to a public company on a major US exchange like NYSE or NASDAQ, that the latest trade price comes back in USD, that it suits questions about a specific stock's current price, and that no other stock or company information is provided.